Claude Managed Agents (CMA) is a hosted agent harness. A developer defines an agent by choosing its model, prompt and tools, and Anthropic then runs three things server-side: the agent loop, tool execution, and a sandboxed Linux container. CMA is meant for work that is long-running, asynchronous and stateful. Its alternative is the Messages API, with which the developer builds the loop themselves.